**What a request gets when no effort level is chosen**

A developer who never picks an effort level on Claude Sonnet 5 receives a balance of token usage and intelligence intended for most use cases. That default is named `high`, unchanged from Claude Sonnet 4.6. To give up some capability in exchange for quicker and cheaper responses, the control to change is the effort parameter of the Claude API, which sets intelligence versus token spend.